Every morning an analytics lead named Tomás pastes the same reminder into his team's Slack channel: be brief, say which dashboard the number came from, stay out of production. He is tired of repeating it to Claude.

Claude Tag, Claude's presence in Slack for Team and Enterprise plans, has a place for this. Channel instructions are standing guidance read in every session in that channel, and they outrank channel memory. Tomás, who belongs to the Claude organization, opens the Configure link in the footer of a Claude reply (available outside Grid-shared channels) and writes a few plain sentences. A pilot channel's instructions might read:

```
Keep answers short and cite the dashboard you used. Only take on reporting questions for this team. Route anything about customer contracts to a human. Never touch production configs.
```

If **Channel member edits** is set to **Block**, members can't edit them, but an assigned channel manager can.